Joining a team whose self-hosted Claude Managed Agents server is already up means you have no server to start, but you still need some setup. Install the newest release of the `ant` CLI. Then find out where the server is and how it expects you to authenticate, which may be through single sign-on. Both answers come from whoever runs the server.